To replace a research preview MCP tunnel that was archived after a leak, a Claude Enterprise organization needs access to MCP tunnels. If no banner appeared on the old tunnel's page in claude.ai, that access has to be requested. Raise it in the message that closes out the four "This is a beta tunnel" steps. Banner or no banner, that final step is always to contact your Anthropic account team.